Both glibc and musl systems can use the Unix socket filter of Anthropic Sandbox Runtime (srt) on Linux, because that seccomp BPF filter is libc-independent. Architecture does matter: the filter is architecture-specific, and the package carries it for x64 and for arm64. Choosing between the two is automatic, since srt detects which architecture it is running on and uses the binary that matches. The filter comes already compiled into that static binary, which is named `apply-seccomp`.